**Questions and answers: competitor analysis and tools in the Brand24 app for Claude**

*What does the Brand24 listing claim that the app does for Claude?*
Brand24 is a social listening app for Claude, which means that it deals with the analysis of online discussions. Its listing claims that, with the app, Claude becomes a source of real-time intelligence of three kinds: brand, market and competitor intelligence.

*Where does that intelligence come from?*
The listing says that it is powered by the user's Brand24 projects.

*How does a user compare brands?*
The sample request in the listing is "Compare my brand with competitors." According to the listing, this request runs an analysis across multiple brands, and the user does not have to build reports manually.

*Which measures does the comparison cover?*
The listing names four. They are share of voice (the portion of the discussion that a brand holds), sentiment (how people feel about a brand), reach and discussion volume.

*How many tools does the Brand24 app provide, and what are they called?*
There are four, and every name begins with `brand24_`. Two have "project" in their names: `brand24_project_stats` and `brand24_project_sources`. The remaining two are `brand24_account_events` and `brand24_topics_overview`.

*Can the questions concern something other than competitors?*
Yes. A user can also ask Claude about their own brand or about campaigns, and the answers are based on the user's Brand24 data.